**I've turned on the Caps Lock voice shortcut in Claude Desktop on my Mac. Do I hold the key down while I talk, and how does the message get sent?**

You tap it rather than hold it. With the voice shortcut enabled in quick entry, the Claude Desktop feature for reaching Claude from any app, dictation goes like this:

1. Press Caps Lock once to start.
2. Speak, and watch your words get transcribed in real time.
3. Press Caps Lock again to stop.
4. Review the transcribed text.
5. Click the arrow to send it to Claude.

Sending is its own step, so you get to read the transcript first. Voice dictation requires macOS 14 or later and the macOS Speech recognition permission.